**One of my grant checks failed. I fixed the config, so can I rerun just that check in the session I already have open?**

No. When any test of a workload authorization grant fails on self-hosted Claude Managed Agents, where grants are a beta feature, the recovery has three parts: correct the cause, wait 5 minutes, and then go through every test again, in order, using new sessions.

The full set means the session with only the `wag` credential's vault, the session with no vault, the unknown agent, the forbidden scope, and the log check for those last two. Tests that passed earlier get repeated as well. Hold off on letting agents rely on the grant until that rerun is done.